**How /eval-builder builds and runs an eval**

`/eval-builder`, in beta in Claude Code since December 14, 2026, works in stages. First it helps the developer build a test set from old pull requests that introduced bugs the team later fixed. Next it runs `/code-review` on each of those pull requests as it was at merge time. Finally it reports which of the bugs `/code-review` would have caught.